**Must my "job started" result and an older job's output go in separate messages? A server tool call is still open and Claude stopped with `tool_use`.**

Put them together. With async tools in the Claude Messages API, a `tool_use` stop is handled as usual even when the response holds a `server_tool_use` or `mcp_tool_use` block without a result: one `user` message answers all of the response's `tool_use` blocks.

A call's first result can be a running result, which reports that the work is still going. Late results, which arrive afterward for earlier async calls, can share the message.

Two restrictions apply while that server tool or MCP connector call is unfinished. Don't hold a wait call (Claude's call to the wait tool), and include only `tool_result` blocks, with no user text.